On Monday morning, Priya, an on-call site reliability engineer, sees that her chart counting errors from her company's Claude Code traces has changed since the weekend rollout. She wonders whether something broke.

The update itself is worth checking first. Claude Code 2.1.346 changed what its OpenTelemetry spans (the individual records in a trace) contain. It added `error.type`, request settings and tool names to them. Failed turns also now have the status error. Because of that last change, Anthropic's Claude Code changelog advises checking dashboards and alerts that count this status.

Priya should therefore review every chart and alert that counts spans with the status error, keeping in mind that failed turns carry it from 2.1.346 on. The new `error.type` field is on the spans too.